Raw bytes are all a Rust program must supply to show Claude a screenshot, because Anthropic's beta Rust SDK for the Claude API base64-encodes images and PDFs itself. For a PNG plus a question, the user turn looks like this:

```rust
MessageParam::user([
    ImageBlockParam::from_bytes(bytes, Base64ImageSourceMediaType::Png).into(),
    ContentBlockParam::text("What error is on the screen?"),
])
```

Note the `.into()` after the image block. When the bytes hold a PDF, the constructor to use is `DocumentBlockParam::from_pdf_bytes(bytes)`.